Claude Opus 4.6 has a strong tendency to use subagents, the specialized agents it delegates work to, and might spawn them where a direct approach would suffice. One example is code exploration when a direct grep call is faster and sufficient. Claude Opus 5 also delegates more readily than prior models. If usage is excessive, add guidance like this sample prompt:

```text
Use subagents when tasks can run in parallel, require isolated context, or involve
independent workstreams that don't need to share state. For simple tasks, sequential
operations, single-file edits, or tasks where you need to maintain context across steps,
work directly rather than delegating.
```